An agent that should answer questions briefly and helpfully, with `Read` as its only listed tool, is defined in two parts in the Claude Agent SDK for Python repository (claude-agent-sdk-python). The instructions go in a Markdown body under the heading `# Test Agent`: "You are a simple test agent. When asked a question, provide a brief, helpful answer." Above them, front matter enclosed by `---` lines carries three fields:

```markdown
---
name: test-agent
description: A simple test agent for SDK testing
tools: Read
---
```

The Markdown file combining both parts is `.claude/agents/test-agent.md`.